An employment lawyer at a hospital group raised her risk estimate on a wage claim slightly, but she believes the case's classification should stay put. Can she skip the question? Under the `/matter-update` skill in Anthropic's litigation-legal plugin (anthropics/claude-for-legal), she can keep it the same but cannot stay silent. The skill accepts `no change` as an answer to its materiality check, the prompt about whether a matter's `materiality` value should move, provided that she says it explicitly rather than implying it by silence. Her answer goes into the matter's history entry in this form:

```markdown
**Materiality check:** [no change / changed from X to Y]
**Reasoning:** [one sentence]
```

She would record `no change` on the first line and one sentence explaining why on the second.